**I keep seeing "profile" twice in the Anthropic SDK's credential order. Aren't those the same thing?**

They rank differently depending on whether you name the profile. Setting `ANTHROPIC_PROFILE` explicitly puts it at tier 3, ahead of the Workload Identity Federation environment variables at tier 4, such as `ANTHROPIC_FEDERATION_RULE_ID` and `ANTHROPIC_IDENTITY_TOKEN_FILE`. The implicit active profile is tier 5, the last stop, and the SDK uses it only when no earlier source yields a credential. In practice, a workload with the federation variables and an active profile federates through the variables, while one that also sets `ANTHROPIC_PROFILE` uses the named profile. Constructor arguments (tier 1) and `ANTHROPIC_API_KEY` / `ANTHROPIC_AUTH_TOKEN` (tier 2) outrank all three.